You've just accepted the Platform Zero Data Retention terms, and this Python SDK call to the Claude API (beta `platform-efs-attestation-2026-11-05`) fails:

```python
page = client.beta.user_profiles.eligibility_lists.list(
    policy="efs_edc_20261119",
    limit=1,
)
```

Access to the zero data retention (ZDR) eligibility list can need a few minutes. Verify the acceptance, and verify that your credential belongs to the organization that serves your customers ("end customers"). A persistent failure, or an empty `data` list, is a question for your Anthropic account team. These checks apply to the 404 error, which is also the expected result when end customers apply directly to Anthropic and you get no list.